# Worked Example: Keeping a Support Agent's Context Clean

Anthropic's article "Building multi-agent systems: When and how to use them" (January 23, 2026) illustrates context protection with a customer support agent that retrieves order history while diagnosing a technical issue.

**The problem.** LLMs have finite context windows, and response quality can degrade as context grows. Context pollution occurs when an agent accumulates information from one subtask that is irrelevant to subsequent ones. A single support agent carries 2000+ tokens of irrelevant order history, which dilutes attention and reduces response quality.

**The fix.** A subagent works in its own clean context. In the article's code, `OrderLookupAgent` makes a separate `client.messages.create` call with its own messages and an order-details tool (the helper functions and the tool are left undefined):

```python
from anthropic import Anthropic

client = Anthropic()

class OrderLookupAgent:
    def lookup_order(self, order_id: str) -> dict:
        # Separate agent with its own context
        messages = [
            {"role": "user", "content": f"Get essential details for order {order_id}"}
        ]
        response = client.messages.create(
            model="claude-sonnet-5-5",
            max_tokens=1024,
            messages=messages,
            tools=[get_order_details_tool]
        )
        # Returns only essential information
        return extract_summary(response)
```

The main `SupportAgent` class places only the status and purchase date in its prompt:

```python
order_summary = OrderLookupAgent().lookup_order(order_id)
# Inject compact summary, not full context
context = f"Order {order_id}: {order_summary['status']}, purchased {order_summary['date']}"
```

**The result.** The lookup agent processes the full history, and the main agent gets only the 50-100 tokens it needs.

**When it fits.** Anthropic says such isolation works best for subtasks producing over 1000 mostly irrelevant tokens, for well-defined subtasks with clear extraction criteria, and for lookups or retrievals that require filtering before use.